Idira Secure Workload Access (SWA) node groups build SPIFFE IDs from templates, and there are two defaults:

```text
Kubernetes: spiffe://<trust-domain>/<node-group>/ns/<namespace>/sa/<service-account>
Unix hosts: spiffe://<trust-domain>/<node-group>/workload/<identifier>
```

Fill in your node group's template to get the ID for Claude Workload Identity Federation. When spiffe-helper writes the identity token to a file for the Anthropic SDK, SWA identifies spiffe-helper itself, so use the values for the place where it runs. On Kubernetes, that means your pod's namespace and its Kubernetes service account.